Law Student is a plugin listed in the Claude marketplace for people studying law. According to its listing, it drills students Socratically (by putting questions to them), briefs cases, builds outlines and runs bar prep sessions tuned to the student's jurisdiction. It also grades IRAC practice, meaning answers written in the issue, rule, application, conclusion format, and it plans the study schedule. The listing attaches one condition to all of these jobs: the plugin does them "without ever writing it for you."